Lena, a senior engineer, studied the guided demo's code in Anthropic's agent-sdk-workshop repository closely. When she reached the breakouts, the exercises where you assemble an agent from parts, she assumed she faced a second architecture and set aside an afternoon to learn it.

A side-by-side reading of two functions shows that she doesn't need to:

| Guided demo | Breakouts |
|---|---|
| `01-guided-demo/agent.py:build_options()` | `02-breakouts/_shared/agent_base.py:_build_options()` |

Both follow the same pattern, and both end up building the same `ClaudeAgentOptions` shape, the SDK options for the agent. They differ in their input: the guided demo's function checks three booleans, and the breakouts' function reads the lists you edit. The `00-warmup` breakout treats seeing this connection as the sign that you are ready to pick one of the main breakouts.